**A research workspace, a literature agent and a benchmark**

Scientists who keep re-explaining their research can use a workspace in which Claude already knows it. Those tracking the literature can use an agent that locates new papers in their field and reports weekly. Judging whether a new model handles their work better calls for a benchmark, here one with five tasks. All three are built in the Claude Academy course "AI Fluency for Scientists (beta)".